`-addext` passes extensions directly to `openssl req -x509`, and Anthropic's command for a manually generated MCP tunnel CA (Claude Platform research preview) uses it three times. Stating the extensions on the command line makes the CA satisfy the tunnel's certificate requirements no matter what the distribution's `openssl.cnf` defaults are.

```bash
openssl req -x509 -newkey rsa:2048 -nodes \
  -keyout data/ca.key -out data/ca.crt \
  -days 3650 -subj "/CN=mcp-tunnel-ca" \
  -addext "basicConstraints=critical,CA:TRUE" \
  -addext "keyUsage=critical,keyCertSign,cRLSign" \
  -addext "subjectKeyIdentifier=hash"
```